**New to this codebase. Our Linked billing customers approved only `org:billing_attribution`, and I've been asked to get each of them their own tokens. What are the steps?**

`org:billing_attribution` is a deprecated scope in Claude Platform Linked billing (beta), and a customer who approved only that scope has no token of their own. Three steps change that:

1. Open your OAuth app's **Permissions** tab in the Claude Console. Under **Billing**, turn on `billing:attribution`, and also turn on **Offline access**.
2. Check that the app has a default workspace, which is where requests made with a customer's own access token run.
3. Have the customer approve again, this time requesting `billing:attribution offline_access`.

Keep `org:billing_attribution` out of that request, because combining it with either of those scopes gets `invalid_scope`.